Recording, proxy, certificate and network events are overridden with empty bodies in the `BotDelegate` class of the Zoom plugin's Linux session-join example for the Zoom Video SDK. A failed SSL certificate verification corresponds to `onSSLCertVerifiedFailNotification`, and a user's video network status to `onUserVideoNetworkStatusChanged`. Proxies are covered by `onProxyDetectComplete()` and `onProxySettingNotification`. For recording, the stubs are `onUserRecordingConsent` and `onCloudRecordingStatus`.

```cpp
virtual void onSSLCertVerifiedFailNotification(IZoomVideoSDKSSLCertificateInfo*) override {}
virtual void onProxyDetectComplete() override {}
virtual void onCloudRecordingStatus(RecordingStatus, IZoomVideoSDKRecordingConsentHandler*) override {}
```